An import buyer receives an offer from an overseas casting vendor. The figures are bare numbers with no sign of which money they are in, and he is inclined to fill in whatever the vendor's country uses.

The supplier bid record in the claude-for-manufacturing plugin's supplier-bid contract does not make that guess. Its `currency` field is required, has the type string or null, and holds the ISO code as the supplier stated it. When the supplier stated none, the field is null, and it is never assumed from the supplier's country.

This follows the contract's general rule that every value is what the supplier stated, with where they stated it, and that an unsupplied field is null, never a default. The casting vendor's record would show a null `currency`, leaving the buyer able to see that the vendor never named one.